Cues on a community theater's lighting desk must fire one after another, and the stage manager confirms each before the next. The volunteer who connected Claude to the desk built a queue that holds back extra commands whenever a reply contains more than one.

Several calls in one reply is parallel tool use: a Claude response can carry multiple `tool_use` blocks. To ask for at most one tool call per turn, a Messages API request sets `disable_parallel_tool_use` inside `tool_choice`. With the Python SDK, where `tools` lists the desk's functions and `messages` holds the conversation:

```python
response = client.messages.create(
    model="claude-opus-5-6",
    max_tokens=1024,
    tools=tools,
    tool_choice={"type": "auto", "disable_parallel_tool_use": True},
    messages=messages,
)
```

The flag sits beside `"type": "auto"`, within the same object. The follow-up request that returns the cue's `tool_result` passes this same `tool_choice`.